An investor relations associate expects a pension client to ask how its closing balance was reached, and he wants to see the steps from opening to closing figure.

The nav-tieout skill, in the statement-auditor plugin of Anthropic's anthropics/financial-services repository, has Claude rebuild a limited partner's (LP's) capital account with this formula:

```
Beginning capital (prior statement ending)
  + Contributions (capital calls paid this period)
  − Distributions (cash + in-kind)
  + Allocated net income / (loss)
      = LP% × (realized + unrealized P&L − management fee − fund expenses)
  − Carried interest allocation (if crystallized this period)
Ending capital
```

Beginning capital is the ending figure on the prior statement. Contributions count capital calls paid in the period, and distributions include both cash and in-kind amounts. Allocated net income is added, or a loss reduces the balance. The carried interest allocation is subtracted only if it crystallized this period. What remains is ending capital, which Claude compares with the statement.